**Which status and error type should my handler expect for modified thinking blocks?**

*Writing error classification for our Claude API client. What identifies the failure about thinking blocks being changed, and when does it show up?*

It arrives as HTTP 400 with the error type `invalid_request_error`, and the message contains this text:

```
`thinking` or `redacted_thinking` blocks in the latest assistant message cannot be modified
```

You can hit it when continuing a conversation after a tool call, on the request that sends Claude's previous message back along with your tool's output. It means your application altered the assistant's thinking blocks before returning them. Your handler should therefore point at the code that builds the message history. The remedy is to send the entire assistant message back unchanged and then append the `tool_result`.